Tomás writes songs with two bandmates and uses Claude without paying for a subscription. He wants to sketch album ideas on a board with Claude and then send his bandmates a link so they can join in.

The feature he has in mind is Claude Whiteboards, where a team brainstorms with Claude on one shared board. When it became generally available, Anthropic said it was rolling out to six plans: Free, Pro, Max, Ultra, Team, and Enterprise. Tomás's Free plan is therefore part of the rollout.

His idea of sending a link runs into a limit, though. On the Free plan, boards can't be shared by link or invite, so he has neither route for bringing his bandmates onto his board. Anthropic's announcement stated this restriction for the Free plan only.